**Q: My agent copies a value from an app on the desktop, and I want to read the clipboard and pipe it straight into my next script. The model picked it, so it's trustworthy?**

Treat it as untrusted and check it first. In code built on the Anthropic Python SDK's computer toolset (beta class `BetaAbstractComputerToolset20260801`), three kinds of data get this treatment: screen contents, window titles and clipboard text. None of them should ever be executed, stored as trusted or forwarded without a check. The model's involvement doesn't make the value safe, because what the screen shows steers the model, and a page, document or message may be trying to manipulate it. Check the clipboard value in your own code before another script receives it.